# What it costs to keep old messages for a running async tool call

Threshold compaction is a beta feature of the Claude Messages API, enabled with the `compact-2026-01-12` beta header and a `compact_20260112` edit. Once input tokens reach a trigger, the API summarizes the conversation into a `compaction` block. Async tools create one case in which the earlier messages must stay.

An async tool call can report back through several `tool_result` blocks. Picture a video export that posts progress and later a final file. If the newest `tool_result` for that export ahead of the `compaction` block has `status: "running"`, the export is running at that block.

In that situation you return the block as usual and leave every original message in front of it. The obligation continues after the export ends. A request without those messages gives the API nothing to pair the export's later results with, and it fails with the `unexpected tool_use_id` error.

The token cost depends on the block. When it holds a summary, only two items from the retained messages count toward input tokens: the running call and its latest result. Claude still receives both. A block without a summary carries no such reduction, although the call accepts its later results in either case.

The retained history has an end point. It comes at a later `compaction` block that meets two conditions: it contains a summary, and no call was running at it. All messages before that later block can then go. One side effect needs attention first. Any `tool_addition` or `tool_removal` block among the dropped messages is undone, so a tool change made through one of them no longer applies.